**A developer asks:** SPIRE Server signs our tokens already. Why would Claude API federation need yet another service running next to it?

**Answer:** That service, the SPIRE OIDC Discovery Provider, is the bridge between a SPIRE trust domain and standard OIDC. It publishes `/.well-known/openid-configuration` plus a JWKS (JSON Web Key Set) endpoint holding the trust domain's JWT signing keys. Once it runs, a JWT-SVID, SPIRE's signed JWT identity, validates like any other OIDC token. A default SPIRE install leaves it out, so you deploy it separately alongside SPIRE Server and list its hostname:

```text oidc-discovery-provider.conf
domains = ["oidc-discovery.prod.example.com"]
```

Anthropic's `discovery` mode depends on the provider being deployed and publicly reachable over HTTPS. `inline` mode registers the JWKS directly instead.